After every run, a script at a crossword-puzzle publisher rewrites the agent's commits so that they show "Puzzle Bot" and a company mailbox. The script is fragile, and the maintainer would like to delete it.

A self-hosted Claude Managed Agents server can put the right author on the agent's commits from the start. Two settings control it:

| Setting | Environment variable | Default |
| --- | --- | --- |
| `git.commit_author_name` | `CMA_GIT__COMMIT_AUTHOR_NAME` | `Claude` |
| `git.commit_author_email` | `CMA_GIT__COMMIT_AUTHOR_EMAIL` | `noreply@anthropic.com` |

They are set as a pair, so the publisher supplies both, for instance `Puzzle Bot` and `puzzlebot@example.com`, instead of changing only one. Both go in the server's YAML settings file, and the change takes effect once the servers are restarted. With neither set, commits keep the author `Claude` and the address `noreply@anthropic.com`.